**Before I pin dependencies for the assistant-ui Managed Agents quickstart, which versions matter and why? Also, who owns the copied-in UI components?**

The quickstart runs on Node 22 with Next.js 16 (App Router). It needs `@anthropic-ai/sdk` 0.109.0 or later, because that release is the first with `event_deltas` (token previews) and the session event helpers. On the frontend, `@assistant-ui/react` 0.14.27 is the first line with the `defineToolkit` / `Tools` API and with the approval gate on `useExternalStoreRuntime`, the hook that receives the app's message array. The copy-in components under `components/` were generated against that version with `npx assistant-ui add ...`, and they are MIT-licensed by AgentbaseAI Inc.